**One sign-in for configuration and inference**

A single sign-in can cover both fetching Claude Desktop's configuration and running inference, provided the inference gateway in `inferenceGatewayBaseUrl` has the same origin as `bootstrapUrl` and `inferenceCredentialKind` is set to `interactive`. Claude Desktop then reuses the bootstrap bearer for inference. This arrangement needs nothing in MDM beyond `bootstrapUrl`, because the app finds the endpoints by RFC 8414 discovery and obtains the token with the RFC 8628 device-code grant. It is the bootstrap authentication mode named bootstrap server as authorization server, or device code.